Sessions in Claude Managed Agents are started at `/v1/sessions`, and each one joins three things. One is the ID of an agent, the object holding model, system prompt and tools, which must have been created already through `POST /v1/agents`. Another is an environment, the template for provisioning the container where tools execute. The last is a set of initial instructions. Together they yield a stateful interaction with the agent that produces an event stream.